A department manager at a health insurer worries about one moment in particular: a colleague asks Claude in a shared Slack channel to pull something from her own calendar, and the answer appears in front of everyone before she has seen it.

Claude Tag, the Claude app that works in Slack channels, can use a member's own claude.ai connectors, called personal connectors, for that member's requests after the member allows it. On the Enterprise plan, a setting puts a person between the result and the channel:

1. Go to `claude.ai/admin-settings/claude-tag`.
2. Under **Claude's access**, select the **Personal connectors** tab.
3. Turn on **Require human review of every message that uses personal connectors**.

With it on, a member reviews every result before it posts to the channel. The setting adds review and does not turn personal connectors off.